**Q: I keep my own modified version of the Claude Buddy apps in a separate folder. How do I make m5-onboard install that instead, and should everyone be setting something like this?**

Set the `M5_BUDDY_DIR` environment variable. In the cwc-makers plugin's m5-onboard skill, it overrides where `install_apps.py --src buddy` finds the app bundle, and it always wins when set.

On Unix:

```bash
export M5_BUDDY_DIR=/path/to/buddy/device
```

In PowerShell:

```powershell
$env:M5_BUDDY_DIR="C:\path\to\buddy\device"
```

Most people should leave it unset. The skill intends it only for the unusual case of pointing at a bundle outside the clone, such as a fork or a customized bundle like yours. Typical installs use the `buddy/device/` directory inside the repo.